**External Storage activity types for workspaces**

`platform_workspace_external_storage_attached` is an activity type in the Claude Compliance API feed (`GET /v1/compliance/activities`) recording that External Storage was attached to a workspace. Once the attach takes effect, the prompts and completions Anthropic retains from that workspace go to the storage's bucket. Its counterpart, `platform_workspace_external_storage_detached`, records that External Storage was detached, either by an update that cleared or changed the workspace's storage or by archiving the workspace.